A pull request that is already open before a developer has opened their laptop is the outcome promised in the description of a Code with Claude session about building a proactive agent workflow. To get there, Claude Code reads the developer's repository and opens that pull request itself, acting as what the description calls a proactive teammate. The Claude Code feature credited with this behavior is called routines.